**Q: We'd like to keep things simple and point both our US and EU traffic at one storage bucket for a Claude user profile on Google Cloud. Does that work?**

It doesn't, because a bucket can serve only one region. In the Claude API's beta endpoint Update Google-Managed Data Controls (`POST /v1/user_profiles/{user_profile_id}/providers/google/data_controls`), the customer-owned storage control `storage` with type `enabled` takes an optional `buckets` map keyed by region code, such as `us` or `eu`. Give each region its own object with `project_number` and `bucket_name` to set its bucket. A value of `null` removes that region's bucket, and a region left out keeps the one it has. While the control is on, at least one region must have a bucket.